**Archive Federation Rule: required credential**

The Archive Federation Rule endpoint of the Claude API (`POST /v1/organizations/federation_rules/{federation_rule_id}/archive`) requires an OAuth access token that carries the `org:admin` scope. A caller gets such a token in one of two ways. The first is to log in with this command:

```bash
ant auth login --scope org:admin
```

The second is to obtain the token from a workload identity federation rule. Admin API keys are not accepted by this endpoint, so they cannot replace the OAuth token.